In Anthropic's Claude for Manufacturing plugin, the `rfq-to-quote` skill lets step 7, the design step that builds an internal CAD estimating model, be skipped for a line that has a current-revision routing. The exception is when the estimator asks for a cross-check, in which case the model is built. Skipping step 7 has no effect on step 8: Gate 3, where the estimator confirms the design, is never skipped along with it.